**What audits, migrations, synthesis and triage have in common**

Document audits, content migrations, research synthesis and triage queues each break into many pieces, demand real judgment on those pieces, and include a step that verifies the outcome. Fact-checking a draft investor update against its source files shares that profile: verifier and skeptic subagents can work on the claims in parallel. The Claude Code feature built for work of this kind is the dynamic workflow (CLI v2.1.154 or later), a script-coordinated run of many agents with a correspondingly higher token cost.